**Q: Why can't I create, edit or archive an agent from Claude Desktop with the Managed Agents MCP server in anthropics/claude-quickstarts?**

Those endpoints were left out on purpose. The TypeScript MCP server for Claude Managed Agents (`managed-agents/mcp-server-typescript`) drives agents that already exist in your workspace, and it deliberately does not expose `agents.archive`, `agents.create` or `agents.update` as tools.

The reasons differ. Archiving an agent is permanent and has no undo, so one bad tool call could brick a production agent. Creating and updating are omitted because, in the quickstart's view, authoring agents belongs in the `ant` CLI or the Console, not in a chat turn. Use one of those to build or change an agent, then start sessions with it through the MCP server.